**Notes only, no reasoning blocks, on Claude Sonnet 5.5**

An agent on Claude Sonnet 5.5 can receive responses where reasoning blocks are absent and the only `thinking` blocks with text are progress updates, the notes Claude writes between tool calls. The request does not have to send a beta header for this. The Claude API setting that produces it is the thinking type:

```
type: "between_tools"
```